The Headless 360 server is how the `crm-autopilot` skill in Anthropic's small-business plugin reaches Salesforce. The business owner adds it as a custom connector. It does not appear in the plugin manifest, for two reasons: the server has a per-org address, meaning an address specific to each Salesforce org, and it has its own OAuth client.